Test cases for a warranty-claim classifier are currently written by hand at an appliance manufacturer, and they look little like what customers really send. The classifier calls Claude with Messages API requests on Microsoft Foundry. Its developer would rather build evals from production requests.

Building evals from real traffic is one use of OpenTelemetry tracing, and Microsoft Foundry has it for the Messages API on all models. OpenTelemetry is a vendor-neutral standard in which a trace records one request through a system and a span records one step, such as a model request. The spans use attributes from the GenAI semantic conventions, so observability platforms that support those conventions can recognize them without extra setup. On Microsoft Foundry, the Messages API is the only API listed with OpenTelemetry support; Managed Agents is not listed.